CKAN MCP Server is a plugin in the Claude marketplace, listed at claude.com/marketplace/plugins/ckan-mcp-server. Its purpose is exploring open data portals that are based on CKAN. The listing gives three portals as examples: dati.gov.it, data.gov and open.canada.ca. That list ends with an ellipsis, so the three are illustrations of CKAN-based portals and do not form a complete set.